Weeks ago, a freelance web developer saved the top effort level for the model he uses most in Claude Code, to get through a hard migration. The job is finished and he wants that saved choice gone without disturbing what he stored for other models.

He runs this command while using that model:

```
/effort auto
```

Claude Code keeps saved per-model levels under the `modelSettings` key in settings files. `/effort auto` clears the saved level for the model currently in use. It leaves the other `modelSettings` entries and any top-level `effortLevel` in place.

The command doesn't reach other models. To change or remove a level saved for a different one, he edits that model's entry in the settings file, for example the one under `claude-opus-5-5` while he is working with another model.